**I have to choose between two redemption modes for Claude's fallback credit and I can't tell what I'm trading off. Can someone spell it out?**

You're choosing between an error and an uncredited response. Fallback credit (beta) lets you present a token from a refused Claude API request when you retry on another model, and redemption runs in `strict` or `best_effort` mode.

If a check on the token fails, `strict` returns a 400 error and bills nothing. If redemption is unavailable, `strict` returns a 529 error. In both situations, `best_effort` serves the retry at the normal price.

So `strict` suits code that wants to stop and decide what to do when the credit can't apply, while `best_effort` suits code that accepts the normal price to get an answer. A few cases return a 400 error even in `best_effort`.